A Claude Platform usage tier does not advance on the strength of the API credits included with Claude Max, Ultra, and Team plans, because those credits don't count toward moving to a higher tier. Linking a Claude Console organization to an eligible plan has one tier effect: a minimum of Start, or a minimum of Build when monthly credits are over $200 USD. Beyond that minimum, claiming the credits leaves the organization's tier as it was.